**My understanding is that the GA version of the Salesforce in Claude plugin only handles sales work. Have I got that right?**

No, the general availability (GA) release widened it. According to the claude.com changelog, Salesforce in Claude gained new skills in three areas when it became generally available: Marketing, Revenue Cloud, and B2B Commerce. Those were added to the sales skills built by Salesforce, which the plugin already had. The result is a plugin for Claude Team and Enterprise plans that carries the Salesforce-built sales skills together with skills for the three newer areas.